With three agent environments in one Google Kubernetes Engine (GKE) cluster, a fishing-charter marketplace has pasted every migration command three times into its plan. One group belongs there only once.

In the self-hosted Claude Managed Agents move to Agent Sandbox `v1beta1`, four commands record `v1beta1` as the only stored version on the custom resource definitions (CRDs). They run once per cluster:

```bash
kubectl patch crd sandboxes.agents.x-k8s.io --subresource=status \
  --type=merge -p '{"status":{"storedVersions":["v1beta1"]}}'
kubectl patch crd sandboxclaims.extensions.agents.x-k8s.io --subresource=status \
  --type=merge -p '{"status":{"storedVersions":["v1beta1"]}}'
kubectl patch crd sandboxtemplates.extensions.agents.x-k8s.io --subresource=status \
  --type=merge -p '{"status":{"storedVersions":["v1beta1"]}}'
kubectl patch crd sandboxwarmpools.extensions.agents.x-k8s.io --subresource=status \
  --type=merge -p '{"status":{"storedVersions":["v1beta1"]}}'
```

Skipping them means later GKE versions refuse new sandboxes. Running them early is dangerous too: every object must already be stored as `v1beta1`, Kubernetes doesn't check this, and an overlooked object can't be read or deleted after `v1alpha1` is gone.